`CLAUDE_CODE_FORCE_SYNC_OUTPUT` is an environment variable that Claude Code, Anthropic's agentic coding tool for the terminal, introduced in version 2.1.129. Setting it to `1` force-enables synchronized output. It exists for terminals that auto-detection misses, and Emacs `eat` is the example given in the changelog.

```
CLAUDE_CODE_FORCE_SYNC_OUTPUT=1
```